**Q: Need debug logs in a file from the TypeScript Agent SDK. Do I set both `debug` and `debugFile`?**

Setting `debugFile` alone is enough. It writes debug logs to the specific file path you give it and implicitly enables debug mode, so `debug: true` isn't needed alongside it:

```typescript
import { query } from "@anthropic-ai/claude-agent-sdk";

for await (const message of query({
  prompt: "Hello",
  options: { debugFile: "/path/to/debug.log" },
})) {
  console.log(message);
}
```

The `debug` option is a boolean, default `false`, that enables debug mode for the Claude Code process. Use `debug: true` when you want debug mode without naming a log path. The `debugFile` option is a string and defaults to `undefined`. Both belong in the `Options` object passed to `query()`.